**Briefing: the tools in the Campaign Monitor plugin for Claude**

The Claude marketplace listing for Campaign Monitor, a marketing platform, names 24 tools. Grouped by name, they fall into three sets.

The campaign tools, along with one API tool, are:

```
get_campaign_performance
get_campaign_content
get_campaign_screenshot
audit_campaign
call_get_api
```

Four tools are named for lists and segments:

```
list_subscriber_lists
get_segmentation_capabilities
preview_segment
create_segment
```

The largest set has fifteen tools for draft emails, each prefixed `draft_campaign_`:

```
draft_campaign_create
draft_campaign_get_branding
draft_campaign_get_email_summary
draft_campaign_add_button_block
draft_campaign_add_image_block
draft_campaign_add_social_links_block
draft_campaign_add_text_block
draft_campaign_replace_button_block
draft_campaign_replace_image_block
draft_campaign_replace_social_links_block
draft_campaign_replace_text_block
draft_campaign_remove_block
draft_campaign_update_global_styles
draft_campaign_update_section_style
draft_campaign_finalise_email
```

Add and replace tools come in matching pairs for four block types: button, image, social links and text. Removal has a single tool.

What the drafting function produces is a draft and not a sent campaign. Asked for something like a win-back email for inactive subscribers, the plugin applies the user's brand colours and fonts, sets a subject line and preview text, and saves the email. Reviewing and sending it are done by the user in Campaign Monitor.

The listing attaches a warning to its tools. Anthropic has no control over which tools a developer makes available, and it cannot verify that they will work as intended or that they won't change. For that reason the listing says, "Only use plugins from developers you trust."